New workflows in anthropics/claude-agent-sdk-typescript need a manual review even though an automated check exists, the repository's CLAUDE.md says. The automation recognizes only jobs that run the Claude Code action or that mention `ANTHROPIC_FEDERATION_RULE_ID`; a job calling Claude by some other route is invisible to it. For the jobs it does recognize, a failure results from breaking the egress-firewall runner or auto permission mode protection. The check is `.github/workflows/workflow-hardening.yml`.